A 400 error can appear when Go code that sets a token budget for thinking is pointed at a newer Claude model. Opus 4.7 and later, Sonnet 5 and later, Fable 5/5.1/5.2 and Mythos 5/5.1/5.2 no longer have budget-based thinking in the Claude API, so they reject the request. Opus 4.6 and Sonnet 4.6 mark the same setting as deprecated. The call to look for in Anthropic Go SDK code is `anthropic.ThinkingConfigParamOfEnabled(budgetTokens)`.